Every job in a family-tree conversion tool begins the same way: a homemade script creates a scratch folder, installs an interpreter and a small database, and tries to wipe it all afterward. The developer wants Claude to parse the files and run queries without that ritual.

What the script imitates is a sandbox. In Claude Managed Agents (beta), the word means an isolated workspace, such as a container, where the agent runs commands and works on files. Choosing a cloud environment, the default option, hands that job to Anthropic. Each session gets its own fresh Linux container on Anthropic-managed infrastructure, and common languages, databases, and utilities are already installed in it.

The developer can retire most of the setup script. If the converter depends on a library that isn't preinstalled, he lists it among the extra packages that the cloud environment installs.